Shoppers using a bike store's chat widget stare at an empty bubble while Claude checks stock through tools and composes an answer. The Go backend creates its loop with `NewToolRunner` and calls `RunToCompletion()`, which runs until Claude produces a final response. The developer assumes that getting streamed output means giving up the automatic loop and writing one by hand.

That rewrite is unnecessary. The tool runner in the Claude API's Go SDK is the beta helper that runs tool calls and continues the conversation automatically, and it has a streaming variant. Two names change: the developer creates the runner with `NewToolRunnerStreaming()` and iterates over it with `AllStreaming()`. The streaming iterator is the counterpart of `All()`, the iterator that the non-streaming runner uses to process each message in the conversation.